A web team that wants gallery and speaker views with automatic switching, mute and unmute buttons, background noise suppression, a camera toggle, virtual backgrounds, audio and video device pickers, and screen or window sharing with annotations does not have to build them by hand. All of these come out of the box in the Zoom Video SDK UI Toolkit, according to the Zoom plugin for Claude. That plugin lives under partner-built in Anthropic's knowledge-work-plugins GitHub repository, and the list appears in its pre-built video UI guide.